A solutions architect must assess a managed offering for agent memory, but all she has is its documentation and no numbers of her own to compare. Twilio's Michael Carpenter described being in the opposite position. He had built local memory and dreaming systems himself for the Feature Factory, his Claude Code project, and he said that is what makes him a good evaluator. He knows what dreaming costs, what memory search latency looks like and which curation rules matter, so he can evaluate Managed Agents from first principles instead of from docs or theory. Carpenter said that if his team moves to managed infrastructure, it will be for the right reasons. Because they had mapped the problem space themselves, he called Anthropic's announcement "validation, not revelation." His example suggests the architect build a small version first and measure it.